**I only want to compare hashes between memory versions. I thought I had to request the full content to get them. True?**

No. On a `memory_version` object from the Claude API's beta List Memory Versions endpoint, `content_sha256` (a lowercase hex SHA-256 digest, 64 characters long) and `content_size_bytes` are filled in whichever `view` you use. They are `null` in two cases only: the version was redacted (`redacted_at` is set), or its `operation` is `deleted`.

The `content` field, the memory's UTF-8 text as of that version, has one extra condition. It is `null` under `view=basic`, as well as for deleted and redacted versions. Because `basic` is the default on list operations, a plain list call gives you hashes and sizes without the text.